Turning one spreadsheet row into a TRES Finance contact takes either one GraphQL call or two, depending on whether the row carries tags. The name is written for every row that passed validation:

```graphql
setCustomAccountName(identifier: $identifier, labelValue: $labelValue)
```

A tagged row also gets this call, which is skipped when the row has no tags:

```graphql
setCustomAccountNameLabelTags(identifier: $identifier, tags: $tags)
```

Claude follows this procedure when it runs `tres-import-contacts`, the skill in the TRES Finance plugin for Claude Code that loads contacts from CSV or XLSX files.